**What does `chats_count` mean on a project with no chats?**

*One project in our Claude Enterprise Compliance API output has `is_coordinated` set to `true` and a `chats_count` of 5,000. Is that five thousand chats?*

Those are sessions. An `is_coordinated` value of `true` marks a project in the new projects experience, and such a project holds remote sessions, in which Claude runs the work, in place of chats. The field keeps the name `chats_count` because both kinds of project are returned with the same fields, but here it counts remote sessions.

The count also stops at 5,000. Seeing exactly that number means the field has reached its limit, so don't treat it as an exact total for the project.